**Migrated my agent this morning and the update went through, but yesterday's session still won't start a workflow run. Bug?**

That's expected. In Claude Managed Agents (beta), changing an agent's `multiagent` type with `agents.update()` doesn't reach sessions that already exist, and they keep the old block. Yesterday's session still has the `coordinator` configuration, which delegates only to its listed agents and can't start workflow runs (background runs of many agents in phases). The `multiagent_20261001` block you sent has no effect on that session.

Test the migration in a fresh session made with `client.beta.sessions.create()`, and give it a budget if workflows are on, because every agent in a run uses tokens.